**Q: How do I hand the Anthropic Java client my own OpenTelemetry tracer provider and switch the content mode to `CONTENT`, both in code?**

Both go through the client builder's `.openTelemetry(...)` method. The tracer provider is set directly on the options builder, while the content mode belongs to the nested `traces` options:

```java
var envOptions = OpenTelemetryOptions.fromEnv();
var client = AnthropicOkHttpClient.builder()
    .fromEnv()
    .openTelemetry(envOptions.toBuilder()
        .tracerProvider(tracerProvider)
        .traces(envOptions.traces().toBuilder()
            .contentMode(OpenTelemetryContentMode.CONTENT)
            .build())
        .build())
    .build();
```

In this Anthropic Java SDK code, `tracerProvider` is the provider you built, for instance with `SdkTracerProvider.builder()`. Starting from `OpenTelemetryOptions.fromEnv()` keeps the options read from the environment. Import `OpenTelemetryOptions` and `OpenTelemetryContentMode` from `com.anthropic.core.opentelemetry`.